**Has Anthropic put out anything practical for banks and other finance firms that want to roll out Claude?**

Yes. On May 5, 2026, Anthropic published an article titled "Deploying Claude across financial services," which introduces a practical deployment guide for financial services firms. Anthropic said it put the guide together to help leaders chart their rollout. The guide walks through each Claude product and describes the pre-built finance agent reference architectures that Anthropic has shipped. It also contains customer examples and an adoption playbook in three phases that, in Anthropic's words, "firms can run against today." The article frames the guide around how financial services firms are using Claude to compress their most time-consuming work.